To pause Claude in a Slack channel and later resume with the same memory, routines, and sessions, the channel can be put away and brought back with nothing erased from Claude Tag's records. Claude gives no replies in the meantime. One risk remains: an organization that has set a session retention period can lose the channel's sessions after their inactivity exceeds it. This is how Claude Tag treats archiving and unarchiving a channel.